**Does an entry in a hillclimb `perf_fields` list need `kind`, `scale` and the rest, like a metric does?**

It doesn't. Those properties belong to `Metric`, which describes what an example is graded on. A `PerfField` in the `hillclimb/v2` `state.json` schema is a smaller object that describes a runtime field to surface in `report.html`, such as latency or tool calls. It has three properties, all strings:

```ts
{ id: string, label?: string, unit?: string }
```

You supply the `id`, and both `label` and `unit` are optional. A bare `{ "id": "tool_calls" }` is therefore a complete entry, and so is the fuller `{ "id": "latency_s", "label": "Latency", "unit": "s" }`. The entries go in the optional top-level `perf_fields` array.